In a debate practice app, students send short rebuttals into a conversation stuffed with evidence packets. The developer needs a floor price: what does one more brief message cost when nothing else about the request changes?

Prompt caching on the Claude Messages API sets that floor. Anthropic's October 2026 test, on Claude Fable 5.1, Claude Opus 5.5, Claude Sonnet 5.5, and Claude Haiku 5.5 with the 5-minute cache, included an unchanged baseline on a conversation of about 101,000 tokens. That request repeated an earlier one byte for byte, read everything from the cache, and wrote nothing. A real turn adds text, and a new turn of about 25 tokens adds under $0.001 to the prompt-side cost at list prices.

The estimate for a short rebuttal is therefore the chosen model's cache-read cost plus that small amount. The read price differs by model, and output tokens are not included.